**I've used Claude through several model changes, and I always focus on making the new model act like the old one. Is there a reason to do anything else?**

Preserving the features and style of a past model is a legitimate goal, but Anthropic also encourages you to explore the changes that newer Claude models bring. They often offer improved performance on complex topics, improved brainstorming and collaboration, and better instruction following, along with other improvements. You may find those gains valuable even though they arrive with a change from what you were used to. One way to explore is to bring the newer model a complex question or a brainstorming session and see how it handles the work.